`proof.md` is the self-contained file that ends a run of either skill in Anthropic's math-proof plugin for Claude Code, `/math-proof:solo` or `/math-proof:siege`. According to the plugin's README, whose examples run `claude-opus-5-5`, the file is the model's own account, and any result that it cites from the literature is quoted from memory. The README's instruction to users is to "read it critically."